**Weekly reports from our Agent Skill keep arriving with broken tables and a blank totals row. Should I tweak the description?**

The description is the wrong lever here. Formatting errors and missing data are failures of output quality, the evaluation dimension that measures whether a Skill produces correct, useful results. When output quality stays consistently low, rewrite the Skill's instructions or add validation steps, such as a step that confirms the totals row is filled in before the report is finished. Description updates belong to other problems: declining trigger accuracy, or coexistence conflicts where Skills overlap. Run the full evaluation suite before promoting the fixed version, and deprecate the Skill if failures persist across updates.